Once an environment has been created on the Claude platform, its type is fixed. A request whose `config.type` value does not match the environment's stored type is therefore rejected by the beta Environments API with status 400. The code attached to that rejection, signalling an attempted type change, is `invalid_config_type_change`.

```
error_code: "invalid_config_type_change"
```